**Is Claude any use after the deal closes?**

Everything I've heard about Claude for Financial Services concerns diligence and memos, so I figured it stops being relevant once we own the company. My job is watching the portfolio.

**Answer:** It stays relevant, because portfolio monitoring is one of the financial workflows that Claude for Financial Services supports. Claude can track performance metrics, compare actual results against budgets, and create standardized reporting. For example, you could have it set a portfolio company's actual results beside its budget and present the comparison in a standardized report.